**Running a client tool and reporting back in the Claude API**

Suppose a request defines a `get_stock_price` client tool and asks, "What's the S&P 500 at today?" The response might ask for the tool with this block:

```json
{"type": "tool_use", "id": "toolu_01D7FLrfh4GYq7yT1ULFeyMV", "name": "get_stock_price", "input": {"ticker": "^GSPC"}}
```

Executing the lookup with `{"ticker": "^GSPC"}` is the developer's job. If the developer chooses to pass the price back to the model, it travels in a later `user` message, with `tool_use_id` repeating the `id` from above:

```json
{"type": "tool_result", "tool_use_id": "toolu_01D7FLrfh4GYq7yT1ULFeyMV", "content": "259.75 USD"}
```

The Claude API calls these two content block types `tool_use` and `tool_result`.